The wildcard arm `_ => {}` is always required in a `match` on `ContentBlock`, the enum that represents each block of a response in the beta Rust SDK for the Claude API. It catches every variant that the code does not name. The reason is that the API can add variants, so listing the known ones is never enough.

```rust
use anthropic::types::messages::ContentBlock;

for block in &message.content {
    match block {
        ContentBlock::Text(block) => println!("{}", block.text),
        _ => {} // always required
    }
}
```